**`claude doctor` and rejected settings**

`claude doctor` is a command run from the terminal that lists the settings entries Claude Code rejected.

```bash
claude doctor
```

It works alongside `/status`, which runs inside a Claude Code session. When Claude Code reports a settings problem at startup and you continue past it, `/status` shows which files are affected, and `claude doctor` supplies the details of each error.